**Catching a deny-everything server before enforcing Inference hooks**

A Claude Enterprise organization can discover that its AI security server denies by default before any real request is blocked. A synthetic prompt goes to the server, and the allow or deny verdict comes back with a round-trip time, measured by Anthropic on a fresh connection with the handshake counted. The prompt travels with whatever URL and headers are typed in the form at that moment, which makes it necessary to fill in stored header values again beforehand. Inference hooks offer this check as **Test connection**.